Last week a mobile developer changed a Claude Code setting to get past a teammate startup error. This week her agent team teammates no longer open in their own tmux panes, and she can't see why a one-time workaround is still in effect.

Setting **Teammate mode** to `in-process` through `/config` is not limited to the session where it was changed. `/config` saves the choice to user settings, so every later session that takes `teammateMode` from user settings starts its teammates in-process as well.

To get split panes back in a later session, she runs `/config` and sets **Teammate mode** to `auto`, `tmux`, or `iterm2`, choosing whichever value she used before. In her case that was `tmux`.